A regional bakery is opening a second shop, and its co-owner, Daniel, wants to send the news to local journalists in the form they expect. He has never written such an announcement.

The draft-content skill in the marketing plugin of Anthropic's anthropics/knowledge-work-plugins repository includes a press release format. It calls for a headline following press release conventions, a dateline and location, and a lead paragraph covering who, what, when, where and why, all in standard press release formatting.

Three parts are left for Daniel to complete. Supporting quotes come as placeholder guidance, and the company boilerplate (the standing description of the business) and the media contact are placeholders. He fills these with his own words and details. To start, he can type:

```
/draft-content press release about our second shop opening
```